**`AccountInfo` (TypeScript Agent SDK)**

`AccountInfo` is the type that the Claude Agent SDK for TypeScript uses for account information about the authenticated user. It has six fields, and every one is an optional string, so code that reads them has to allow for missing values. The last field, `apiProvider`, identifies the API backend, with values such as `"firstParty"` or `"bedrock"`.

```typescript
type AccountInfo = {
  email?: string;
  organization?: string;
  subscriptionType?: string;
  tokenSource?: string;
  apiKeySource?: string;
  apiProvider?: string; // API backend, such as "firstParty" or "bedrock"
};
```